**Using Claude in Slack channels without a linked account**

Slack users with no linked claude.ai account can assign work to `@Claude` in channels after their organization switches to Claude Tag. The earlier Claude in Slack had each user link an account of their own, while Claude Tag acts under one team identity in channels. Open access is only the default. An admin who wants just organization members to hand Claude work can narrow it, and the control for doing so is the access restriction setting.